The "4. Threats" table is the core of the bootstrap threat model in the Claude Cookbook vulnerability detection agent recipe (published April 22, 2026), which uses the Python Claude Agent SDK with `claude-opus-4-7`. "Bootstrap" means the first draft, made from code alone before any application owner is interviewed. The table has six columns:

```
## 4. Threats
| id | threat | surface | asset | impact | likelihood |
```

In the sample run against `canary.c`, a small C file with planted bugs, the agent filled in seven rows, T1 through T7. Code-level bugs carried file and line references such as `canary.c:8-9`.